The `project_ids[]` filter on `GET /v1/compliance/apps/sessions/remote`, the Claude Compliance API's list of cloud-run sessions, has two rules about companion parameters. It cannot appear together with `user_ids[]`, and it needs exactly one `organization_ids[]` value. Violating either rule yields a 400 `invalid_request_error` with the matching message:

```text
project_ids[] cannot be combined with user_ids[].
```

```text
project_ids[] requires exactly one organization_ids[] value.
```